A board game designer works with an agent on a rulebook, sending a few messages at breakfast and more after dinner. The developer behind the tool noticed that the agent's environment shuts down in between, so he started pasting the entire draft into every new message.

The pasting is unnecessary with self-hosted Claude Managed Agents on Kubernetes or Docker Compose. An agent keeps its files in its sandbox's working directory, which on both is `/workspace`, and each session has its own volume there. When the session goes idle the sandbox stops, and the next sandbox for that session finds the same files.

If the agent saves `/workspace/rulebook.md` in the morning, it can open that file in the evening. Volumes don't last forever, though: Docker Compose removes an idle session's volume 7 days after its last turn unless configured otherwise, and Kubernetes applies an idle limit that you set.